A fund administrator receives ten suggested consolidation rules for her TRES Finance ledger and asks whether each was tested on its own or the batch was checked as a whole. In the validation gate of the `tres-rollup-rules` skill, part of the TRES Finance plugin for Claude Code, Claude walks the candidate rollup rules one at a time. For each it runs the `tres-rollup-review` skill's Check 1, which is one `subTransactionRollupRulePreview` call, followed by Check 2 and Check 3. It then records a verdict of PASS, DROP or FIX together with the exact sub-transaction and parent-transaction counts. Although the review skill is loaded only once, the checks are per candidate: her ten candidates mean ten preview calls and ten verdicts.